The work-product header on each clearance memo, portfolio memo and cease-and-desist draft from Anthropic's ip-legal plugin depends on a role the user chooses during setup. The choices are a lawyer or legal professional, a registered patent agent, a non-lawyer who has attorney access, or a non-lawyer who lacks regular attorney access. This question about the day-to-day user comes in Part 0 of the `cold-start-interview` skill in the claude-for-legal repository, before the interview gets into IP specifics.